Since the eval runner for her subtitle-cleanup service halts whenever its files change, a developer reasons that the tuning agent is safely fenced in and that she can be generous with permissions.

That overrates the check. In `/claude-api hillclimb`, the loop that improves a Claude app against a fixed eval, the scaffold's harness-integrity gate compares a hash of harness files with the last approved hash. It is a change detector and does not form a second security boundary. It leaves out `node_modules/`, interpreter versions, SDK versions and any file not listed in `harness_paths`. It also cannot stop an agent that can already write anywhere the user can.

Containment comes from the scope of the allowlist entry, the standing approval she gives for the session. She should restrict that entry to the one runner command and pin the runner's dependencies with a lockfile and `npm ci`.